Ahead of a model retirement, a Go developer at a tide-and-surf forecast app switched her agent to another model and considered the migration done. The dawn report job, however, is still tied to the old configuration.

The job is a scheduled deployment in Claude Managed Agents (beta, header `managed-agents-2026-04-01`), which starts sessions on a cron schedule. A deployment runs one version of its agent and keeps it even when the agent changes, so editing the agent alone alters nothing about scheduled runs.

After fixing the agent, she updates the deployment and passes the same agent ID again, which moves it to the latest version. The field is `agent`, spelled `Agent` in Go and C#. If the deployment is paused, she then unpauses it. The Python form:

```python
client.beta.deployments.update(deployment.id, agent=agent_id)
client.beta.deployments.unpause(deployment.id)  # only if paused
```